Seeing a 403 that mentions an organization on a memory or vault request, and an unexplained 404 on a file download, can mean one problem with two faces. For code calling the Claude API from a `limited` cloud sandbox in Claude Managed Agents (beta, header `managed-agents-2026-04-01`), both symptoms can trace back to an API key that another organization owns. The 403 covers vaults, vault credentials, memory stores, memories and memory versions, and it points at the reason. The 404 covers file uploads and downloads and gives no such hint, so check who owns the key.